Claude Fable and Claude Mythos support structured outputs in matching versions: 5, 5-1 and 5-2. The Fable IDs are `claude-fable-5`, `claude-fable-5-1` and `claude-fable-5-2`. The Mythos IDs are `claude-mythos-5`, `claude-mythos-5-1` and `claude-mythos-5-2`, and `claude-mythos-preview` is supported too. On Claude Platform, structured outputs makes the model's response follow a JSON schema sent with the request.